Tomás is building an internal dashboard and hits a settings change whose earlier value is null. It concerns how answers drawn from colleagues' connected tools get posted in calls attended only by staff and outsiders they trust. He isn't sure what to display.

He is reading `claude_meetings_reply_limit_members`, an update type in the `updates` array of a `ClaudeOrganizationSettingsUpdated` activity from the Claude Compliance API's `GET /v1/compliance/activities`. It records a change to the limit on how replies from members' connectors post in meetings with only members and trusted guests (outside people whom a member trusts).

Values are `"members_choose"`, `"never_post"`, `"require_review"`, `"unspecified"` or null. A null `previous_value` means the organization had never set the limit, so members chose.

```json
{
  "type": "claude_meetings_reply_limit_members",
  "previous_value": null,
  "current_value": "require_review"
}
```

His dashboard can label that earlier state "not set; members chose."